**`created_at` and `updated_at` on a review case**

`created_at` and `updated_at` are date-time strings on every case returned by the Claude API's beta List Review Cases endpoint (`GET /v1/compliance/review/cases`). `created_at` is when Anthropic sent the case, and the time to respond starts there. `updated_at` is when the case last changed, which happens when Anthropic sends it, when it closes, and when Anthropic sends a notice about it.

```json
"created_at": "2019-12-27T18:11:19.117Z",
"updated_at": "2019-12-27T18:11:19.117Z"
```